**Q: I have an expert network call tomorrow and a management presentation later in the week. Am I right that the Private Equity plugin for Claude can prep me for both?**

Yes, both fall under its `dd-meeting-prep` skill, where "dd" stands for due diligence. The Private Equity plugin's listing in the Claude marketplace names four kinds of due diligence meeting that the skill prepares you for: management presentations, expert network calls, customer references, and advisor sessions. For these meetings it generates targeted question lists, benchmarks to reference, and red flags. You could use it once for the expert call and again for the management presentation. The plugin also offers a slash command named `/dd-prep`, described as "Prep for a diligence meeting or expert call."